**The Claude for Open Source Program from application to end: a timeline**

*Before applying.* An open-source contributor checks which of the program's categories describes them. Some categories look back over time. A community builder, for instance, needs one repo that had 20 or more unique external contributors with merged pull requests in the last 12 months. Others depend on standing. A core contributor is a listed committer or maintainer on a recognized foundation or language project such as the Linux kernel, Kubernetes, CNCF, CPython, Django, Rails, the Rust team, the Node.js TSC, an Apache PMC, or similar. A maintainer of critical infrastructure maintains at least one repo with an OpenSSF criticality score of 0.4 or above.

*Applying.* The contributor submits an application to Anthropic, which describes the program as its way of thanking open-source contributors for their work.

*The 6-month period.* A participant has Claude Max 20x free for 6 months.

*Shortly before the end.* Anthropic emails the participant ahead of the date on which the complimentary subscription stops.

*After month six.* The complimentary subscription ends, and the account takes one of two paths. If the participant had a paid plan, that plan comes back at its earlier level and rate unless the participant cancels it. If there was no paid plan, the account goes back to the free plan.